On Claude Enterprise, a member with custom roles may be unable to create skills or add their own plugins even though **User-created skills** (or **Members can create plugins**) is on for the organization. The missing piece can be at the role level, where one or more of the member's roles must include a specific capability. The reverse doesn't work: no role can supply a capability the organization has turned off. The capability is **Create skills**, found on a role's **Capabilities** tab at **Organization settings > Roles**.